`agent_with_overrides` reaches only part of a multiagent session in Claude Managed Agents (beta). The overrides, which replace `model`, `system`, `tools`, `mcp_servers` or `skills` for a single session at create time, apply to the coordinator and to its `{type: "self"}` copies. An agent that appears in the roster by ID is unaffected and always uses its own as-created configuration.